**I picked "My organization" under "Who reviews flagged cases?" twenty minutes ago. What did I actually change, and is it live yet?**

You turned off Anthropic Human Review, the arrangement in which a small, specialized Anthropic team can review what automated safety monitoring finds. That setting applies on Claude Platform to workspaces using Anthropic-managed storage, when the Claude Console displays it. Its two options map directly to the feature: **Anthropic** switches Human Review on, and **My organization** switches it off.

At twenty minutes, the change may not be live. A change in either direction can take up to 2 hours to apply, so wait out that period before treating the new setting as active.